**Judging style and design in an Agent Skill's output**

How well a report reads, how a chart looks and whether a result "feels right" all matter, yet they are hard to break into pass/fail checks. When evaluating an Agent Skill, leave writing style, visual design and similar qualities out of the assertions, which are the eval's verifiable statements and are meant for objectively checkable things. The step better suited to catching these subjective qualities is human review.